# Troubleshooting: `rm` messages in Claude Code permission prompts

Each message below comes from Claude Code's protection of critical paths, the directories such as the root, your home directory, and your working directory that it guards from `rm` and `rmdir`.

### `This shell -c script runs rm and could not be checked`

The command passes a script to a shell with `-c`, and it counts as a critical-path removal. Read the script before you approve it.

### `Dangerous rm operation not ruled out — the shell may read this command differently than it was parsed`

The shell might interpret the command differently than Claude Code did, so a removal could sit in a part that went unchecked. This can appear when the command contains no `rm` at all. A `Bash` or `Bash(*)` allow rule can't approve it, and neither can sandbox auto-allow mode or a `PreToolUse` hook that returns `"allow"`. Read the command, then approve the prompt.

### `This command could not be checked for dangerous rm operations: the shell may read it differently than it was parsed.`

This is a denial from that same check, seen in `auto` or `bypassPermissions` mode. After the denial, you can run the command in your own shell.

### `Dangerous rm operation on mounted drive path: <path>`

On macOS, Linux, and WSL, a recursive `rm` is aimed at a listed mounted drive path, for example `/mnt/c` or `/Volumes/USB/build`. A target ending in `/*` produces this reason even without the recursive flag, because `rm /Volumes/USB/build/*` is read as removing `/Volumes/USB/build`.

### `Dangerous rm operation on critical path: <path>`

Aiming `rm` at `/Volumes`, `/media`, or `/mnt` itself gives this reason instead of the mounted drive one, whether or not the `rm` is recursive.